How narrow should a Workload Identity Federation rule for GitHub Actions be? As narrow as the workload allows. The exception arises when a single rule has to admit more than one event type from a repository to the Claude API, say branch pushes and environment-gated deployments. Their tokens' `sub` claims end in `ref:...` and `environment:...` respectively, and pull-request runs end in `pull_request`. Only in that situation should you widen the rule's `subject_prefix` to `repo:your-org/your-repo:*`, pairing it with a constraint on `claims.ref`.